**`context` as a staleness warning (Claude API citations)**

The `context` field of a Claude API document block, which Claude can read but not cite, can hold a warning that the document may be stale. The Claude Cookbook citations notebook does this with a loyalty program article for PetWorld, a made-up company. Its `context` value reports that the article has gone 12 months without an update and directs Claude to tell the user the content may be incorrect:

```python
"context": "WARNING: This article has not been updated in 12 months. Content may be out of date. Be sure to inform the user this content may be incorrect after providing guidance.",
```